**Stating a request to Claude plainly**

A request that is tangled or roundabout is worth rewriting before it goes to Claude. Suppose a user writes several wandering sentences about a trip and never says what is wanted. Replacing them with "Suggest a two-day itinerary for Lisbon" makes the task obvious. This habit is the prompting principle of explaining the ask simply and clearly, and it matters because Claude works best with instructions that are clear and specific.